Tier-based rate limits, the standard ones on the Claude API, are what govern the Files and Skills endpoints. The per-organization requests-per-minute figures of Claude Managed Agents (beta) cover a different set of endpoints: Agents, Sessions and Vaults at 300 RPM for creates and 600 RPM for other operations, and Environments at 60 RPM. None of those three numbers describes the limit on a Files or Skills request.